**How to set up regulatory-legal**

These steps prepare regulatory-legal, the Regulatory Counsel Plugin in Anthropic's claude-for-legal repository, for its first use.

1. **Connect a legal research tool before anything else.** The plugin's README puts this first because the citation guardrails depend on it. Skipping the step does not stop the plugin from working, but every cite will carry a `[verify]` tag, and the reviewer note above each deliverable will record that sources weren't verified.

2. **Review the bundled connectors.** The file `.mcp.json` ships with two general ones. Slack can search messages, read channels and find discussions. Google Drive can search, read and fetch documents. More regulatory feed connectors can be added when partner URLs are available, and direct regulator RSS or email serves as the fallback.

3. **Check for a Slack MCP server if owners need to be notified.** Gap assignments, due-date reminders and alerts about NPRMs (notices of proposed rulemaking) require one in your environment. In its absence the gap tracker and comment tracker keep working, no notifications are posted, and the skills flag ungated items in the status report instead.

4. **Run the cold-start interview.**

```
/regulatory-legal:cold-start-interview
```

The interview asks which regulators you watch, connects your policy document folder and learns what "material" means to you. From those answers it builds a watchlist and indexes your policy library, the set of internal policies that new regulations are compared against.